**Will changing our provider connection affect conversations in progress?**

*We're about to update connection and credential settings in the Enterprise Admin Console. Could somebody's open session in Claude Desktop suddenly switch over halfway through a task?*

It won't. When Claude Desktop 3P is managed from the Enterprise Admin Console, a running session never has its connection or credential settings changed underneath it. Someone working in a session keeps the connection it was using.

The model list is the single exception to that rule. In Claude Desktop 20.12914.0 or later, a model list change applies without a relaunch, unless another change needs a relaunch, in which case the new list waits for it.